Bumping only the core Anthropic SDK leaves an upgrade to Claude API version `2026-10-21` unfinished if the project also uses a platform package for Bedrock, Vertex, Foundry, AWS or Google Cloud. In TypeScript the leftover package pulls in a second, older `@anthropic-ai/sdk`; in C# it installs but can fail when it runs. The remedy is one combined upgrade: v1 for TypeScript packages like `@anthropic-ai/aws-sdk`, 1.0.0 for C# packages like `Anthropic.Vertex`, and 3.0.0 for Java artifacts like `anthropic-java-foundry`. No SDK upgrade is made for Bedrock calls to models numbered 4.6 or lower.